Anthropic is the manager of rate limits for Claude Models on Google Cloud (Anthropic managed), while Google Cloud takes care of access and billing. An organization checks its current limits in one of two places. In a browser, it opens the Claude Console and goes to `platform.claude.com/spending/rate-limits`. From a program, it calls the Rate Limits API, which is available on this offering for reading limits and uses the base URL without the workspace.